**`/cd` before Claude Code v2.1.246**

`/cd`, the Claude Code command that moves a session to another primary working directory, behaved differently before v2.1.246. It didn't apply the new directory's settings, hooks, MCP servers, or skills until you resumed the session. Its trust prompt for an untrusted directory also didn't list what that directory's settings would activate.